Two colleagues at a small health-and-fitness app company disagree about whether a developer event is worth their time. One wrote her first program that uses Claude last week and fears everything will go over her head. The other has built AI features for years and expects an introduction he doesn't need.

According to Anthropic, Code with Claude is meant for both of them. This series of developer events, hosted by Anthropic, is designed for software developers, engineers, and technical leaders who are building with AI. Anthropic's description for the Tokyo event of 10 June 2026 says: "Whether you're just getting started with Claude or are an experienced builder, you'll find sessions tailored to your level." Their chief technology officer, as a technical leader, also falls within the intended audience.